A nonprofit's fundraising director needs a twenty-slide presentation for her board. She would like it built quickly, and she worries that slides made in parallel will end up looking as if different people designed them.

Claude for PowerPoint, Anthropic's add-in for Microsoft PowerPoint, has a method for this, described in Anthropic's announcement of December 16, 2026. It can work on several slides at the same time. It uses the first slide it builds as a style guide for the rest of the deck, so the later slides take their look from one common reference. For the director's board presentation, that first slide is the one the others follow. Anthropic announced the capability together with better handling of company templates and better choice of charts.